Deleting a personal or project skill isn't necessary if your only goal is to prevent Claude from triggering it unprompted in Claude Code. Two options leave the skill in place. One avoids touching `SKILL.md`: give the skill the value `"user-invocable-only"` in the `skillOverrides` setting. The other is an edit to the YAML frontmatter at the top of the file, where you add `disable-model-invocation: true`.